Bytes generated at runtime can be uploaded to the Claude API from Python without first being saved to a path. A tuple of filename, content and content type is an accepted form for file upload parameters in the Anthropic Python SDK, alongside a `BinaryIO` file-like object and a `PathLike` object such as `pathlib.Path`. Any of the three can be given as `file` to `client.files.upload()`.

```python
from anthropic import Anthropic

client = Anthropic()

# (filename, content, content_type)
client.files.upload(file=("notes.txt", b"first draft", "text/plain"))

# BinaryIO file-like object
with open("/path/to/file", "rb") as f:
    client.files.upload(file=f)
```